Removing a skill by its ID is a DELETE request to /v1/skills/{skill_id}, and in the Anthropic Go SDK (anthropic-sdk-go) it yields an `*anthropic.DeletedSkill` from `client.Skills.Delete`. Getting a listing of skills is a GET request to /v1/skills, which yields a `*pagination.PageCursor[anthropic.Skill]` from `client.Skills.List`. Each call also produces an `error` as its second value.

```go
// skillID is a string; body is an anthropic.SkillDeleteParams
deleted, err := client.Skills.Delete(ctx, skillID, body)

// params is an anthropic.SkillListParams
page, err := client.Skills.List(ctx, params)
```